In the Clinical Trial Protocol skill in anthropics/healthcare, steps 2 and 3 write the first eight sections of the protocol. Step 2, Foundation, covers sections 1-6 (summary, objectives, design and population) and saves them to `02_protocol_foundation.md`. Step 3, Intervention, covers sections 7-8 (administration and dose modifications) and saves them to `03_protocol_intervention.md`.